**Decision guide: fitting content into a Zoom Team Chat card**

Developers of Zoom Team Chat chatbots build messages from components, and each kind has its own capacity. The figures here come from the message card reference in the team-chat skill of the Zoom plugin, a partner-built Claude plugin in the `anthropics/knowledge-work-plugins` repository.

**Is the content running text?** A `message` component holds plain text, and message text may be as long as 4,096 characters.

**Is it a set of labeled facts?** A `fields` component shows key-value pairs in columns. Keys are limited to 256 characters, and so are values.

**Does the user choose among a few actions?** Buttons in an `actions` component are clickable and trigger webhooks. One message can carry up to 5 buttons, and the text on each stops at 40 characters.

**Are there more than five choices?** Six or more buttons would exceed the per-message limit. A `dropdown`, which is a select menu, accepts as many as 100 options:

```javascript
{
  "type": "dropdown",
  "select_items": [
    { "text": "Option 1", "value": "opt1" },
    { "text": "Option 2", "value": "opt2" }
  ]
}
```

**Should the card signal its meaning with color?** A `section` groups components and accepts a hex `sidebar_color`. The reference recommends choosing by meaning: `#10b981` (green) for success, `#f59e0b` (orange) for warnings, `#3b82f6` (blue) for info, and `#ef4444` (red) for errors or destructive actions. Arbitrary colors that mean nothing are discouraged.

**Is the design ready to try?** The reference points to the Team Chat App Card Builder, found at https://appssdk.zoom.us/cardbuilder/, for generating the JSON, previewing the card and testing its layout.